A QA engineer building a screen-clicking agent worries that its clicks will land beside the buttons she expects, and she suspects the size of the screenshots she sends plays a part. She wants to see how a working example prepares its images.

The computer-use-best-practices quickstart in Anthropic's anthropics/claude-quickstarts repository lists correct screenshot sizing among its features. The file to read is `computer_use/image.py`. It ports the API's reference resize, with two stated aims: the model sees exactly the pixels that are sent, and click coordinates stay accurate. The project is a macOS-only reference implementation intended for reading and modification, so she can study that file and adapt its resizing to her own agent.